Seeing `"content": null` on every entry from the beta List Memory Versions endpoint on Amazon Bedrock is the expected default for Claude Managed Agents memory stores. List, create and update operations leave the text out by using the `basic` form, whereas retrieve operations use the `full` form and include it. Getting the text in a listing costs page size, since full listings return no more than 20 items per page. The setting that switches between the two forms for a `memory` or `memory_version` is the `view` query parameter.

```http
GET /anthropic/v1/memory_stores/{memory_store_id}/memory_versions?view=full&limit=20
```